Time per problem, and not only cost, can respond to a per-request setting on the Claude Platform. Claude Fable 5 needed 7.9 minutes per problem at its default and 4.5 minutes after one change, in Anthropic's measurement on DeepWideSearch. That benchmark's 220 questions cover 15 domains and mix multi-hop retrieval with collecting many rows, and each configuration was run 3 times. The change was setting effort, which exchanges cost for intelligence, to `low`.